Before letting her team use auto mode in Claude Code, release manager Yuki wants to read the built-in rules about risky Git operations, and to see how her own settings change the picture.

Claude Code prints the auto mode classifier rules built into it as JSON with `claude auto-mode defaults`. A sibling command, `claude auto-mode config`, shows those rules with her settings applied:

```bash
claude auto-mode defaults
claude auto-mode config
```

To narrow the built-in list, `--label <prefix>` prints only the rules whose label starts with that prefix, matched case-insensitively:

```bash
claude auto-mode defaults --label 'Git Destructive'
```

Typing `'git destructive'` in lowercase matches the same rules. Yuki needs Claude Code v2.1.208 or later for this.